**Error results for the memory tool**

Error handling for the Claude API's memory tool follows patterns similar to those of the text editor tool. The application's handler reports a failed file operation in the `tool_result` block that it returns to Claude. Two fields carry the failure: `content` holds the message, and `is_error` is set to `true`. A `create` call on an existing path, under the reference behavior, produces this result:

```json
{
  "type": "tool_result",
  "tool_use_id": "toolu_01C4D5E6F7G8H9I0J1K2L3M4",
  "content": "Error: File /memories/notes.txt already exists",
  "is_error": true
}
```